"No review was started: manual reviews can only be requested by someone with write access to this repository." Claude can post this reply when a person without enough permission requests Code Review in Claude Code on a pull request that isn't their own. The `@claude review` command requires write, maintain, or admin permission, and on pull requests from forks that permission must be held on the base repository. Having a person with write access post the command resolves it.